An unresolved `GoogleCredentials` reference in a Java file that works with Claude through the Anthropic Java SDK may simply lack its import. Trying the `com.anthropic` prefix, where `AnthropicClient` and `MessageCreateParams` are found, is the wrong guess for this class. The package to name in the import statement is `com.google.auth.oauth2`.

```java
import com.anthropic.client.AnthropicClient;
import com.google.auth.oauth2.GoogleCredentials;
```